# `content` compared with `source` in an `anthropic_beta_skill` file block

The Anthropic Terraform provider describes a Claude skill (a directory of files with a root `SKILL.md`) through the `file` blocks of its `anthropic_beta_skill` resource. Every block must have a `path`, such as `"my-skill/SKILL.md"`, and must then set either `content` or `source`, never both and never neither.

| | `content` | `source` |
|---|---|---|
| Value | The file's content as UTF-8 text | The path of a file on disk to upload |
| Example | `"- lowercase keywords\n- one clause per line\n- prefer CTEs\n"` | `"${path.module}/files/template.xlsx"` |
| Listed in `source_sha256` | No | Yes |

Binary or large files are the intended use for `source`. For such a file, Terraform state stores the SHA-256 and nothing more. The read-only map `source_sha256` collects these hashes in lowercase hex, with each file's `path` as the key.

The `source` attribute also suits uploading a folder in bulk. This pattern publishes everything in an example directory called `runbooks`, whose name has to match the `name` in its `SKILL.md`:

```terraform
dynamic "file" {
  for_each = fileset(path.module, "runbooks/**")
  content {
    path   = file.value
    source = "${path.module}/${file.value}"
  }
}
```

The word `source` has a second meaning on the same resource. At the top level it is a read-only string telling where the skill comes from, with the value `custom` when Terraform manages the skill. It sits alongside the other read-only attributes: `id`, `type`, `created_at`, `latest_version_id` for the newest version's ID, `updated_at` for the time the latest version was last updated, and `source_sha256`.